Knitting patterns arrive as PDFs full of stitch charts, and a craft app lets users pick which Claude model explains them. The developer has started a hand-kept list of "models that accept documents" and a startup check that looks for an opt-in switch.

Neither is needed. PDF support is available on every Claude model, and it is always on in both the Messages API and Managed Agents, so nothing has to be enabled. In the Messages API, the app adds a `document` block to the user message, here with base64 data in `pdf_data`:

```python
{
    "type": "document",
    "source": {
        "type": "base64",
        "media_type": "application/pdf",
        "data": pdf_data,
    },
}
```

The conditions depend on the file and the platform. A PDF must be standard, with no password or encryption. Amazon Bedrock, Amazon Bedrock (bedrock-runtime) and Claude Models on Google Cloud (Google managed) take base64 sources only. Microsoft Foundry needs a Hosted on Anthropic deployment for `file_id` sources.